**Q: Does Claude's Code Review have to run the same way on all our repositories? And can I see what each one is costing us?**

Each repository gets its own trigger. After setup, the **Code Review** section lists your repositories in a table, and for each one you choose when Code Review for Claude Code runs: "Once after PR creation" (a single run when a PR is opened or marked ready for review), "After every push," or "Manual." The same table shows each repo's average cost per review, based on recent activity. Code Review is available on Team and Enterprise plans, excluding organizations with zero data retention enabled.